An undergraduate preparing for a university contest has installed a solver plugin and wonders whether he needs a special command, or whether he can simply type his question. With the math-olympiad plugin from Anthropic's anthropics/claude-plugins-official repository, ordinary phrasing is enough. The description of its math-olympiad skill says it activates on requests such as "solve this IMO problem", "prove this olympiad inequality", "verify this competition proof", "find a counterexample" or "is this proof correct". It also activates on any problem that contains "IMO", "Putnam", "USAMO", "olympiad" or "competition math". The plugin's README shows the usual form:

```
> Solve this IMO problem: [statement]
```

If the student mentions that his problem comes from the Putnam, that word alone matches the description.